**To save a round trip, I bundled a user message with my MCP elicitation answer in one Bedrock Send Events call and got a 400. Why?**

That combination is not allowed. In the beta Managed Agents Send Events endpoint on Amazon Bedrock, a request holding a `user.mcp_elicitation_response` event may also hold only other `user.mcp_elicitation_response` events and `user.interrupt` events. Any other type, including `user.message`, makes it fail with a 400 error, so send the message in a separate request. The request also fails with a 400 if the service does not support MCP elicitation.

Watch the order when you include an interrupt. Events apply in the order sent, so an `accept` followed by a `user.interrupt` that reaches the thread makes no tool call.